An agent, an environment and a graded run together make up the live managed agent that a founder finds in their Console at the end of one of Anthropic's guided builds on Claude Managed Agents. When the task is a recurring one, a scheduled deployment is added to those three parts. The guided build is the Claude Code skill launch-your-agent.